`reservationEvent` is the Zoom Rooms API operation for checking in to or out of a workspace reservation. The `rooms.md` inventory in the partner-built Zoom plugin (anthropics/knowledge-work-plugins) lists it in the Workspaces tag, along with `userListReservations`, which returns a user's workspace reservations, and a call that lists workspaces released by timeout. In that order, the three requests are:

```
POST /workspaces/events
GET  /workspaces/users/{userId}/reservations
GET  /workspaces/released_workspaces_by_timeout
```